The lesson reflection for the Creative Value Lens, in Claude Academy's AI Fluency for Creative Work course, follows an exercise in which learners rate their own pieces for Expression, Connection and Distinctiveness. It first asks which rating was hardest to justify, and whether the difficulty was in the work or in the learner's honesty about it. It then asks which dimension would hurt most if it changed without the learner noticing.